Whether a person works with Claude Code in the terminal, in the VS Code extension or in the desktop app, a beta plugin for vulnerability scanning is open to them. Anthropic stated on Jul 22, 2026 that the beta covers all Claude Code users across those three surfaces. The plugin in question is Claude Security.